**Watching a sandbox command as it is written**

To see the command for the Claude API's code execution tool while it is being generated, enable streaming with `"stream": true`. The call first announces itself through a `content_block_start` event holding a `server_tool_use` block with a name such as `bash_code_execution`. The command text comes afterward as partial JSON in `content_block_delta` events. The deltas to read have the type `input_json_delta`, with the text in `partial_json`.

```sse
event: content_block_delta
data: {"type": "content_block_delta", "index": 1, "delta": {"type": "input_json_delta", "partial_json": "{\"command\": \"python analyze.py\"}"}}
```